Two employees of a large customer give a meeting-room booking vendor contradictory reports. One followed a private link from the vendor's developer and was offered account creation through Claude. The other added the connector normally and got no such offer. Both belong to a Claude Enterprise organization.

Both results fit how sign-up from your connector works in the signing in with Claude beta. People in a Claude Enterprise organization don't get the **Continue with Claude** dialog box when adding a connector. The connector's test page on claude.ai, which **Copy test link** in the Claude Console points to, is the exception: it can display the dialog box for Enterprise accounts too.

A dialog box seen on the test page therefore doesn't mean Enterprise customers will see it from the listing. On an Enterprise plan, the test might also be blocked or add the connector for the whole organization.